**Q: For a customer success story, I figured the point is to make our product the hero. Does Anthropic's `/brand-review` skill back that up?**

Its guidance points the other way. The tone-by-situation guide in the Marketing plugin's brand-review skill says a customer success story should be celebratory, specific and crediting the customer.

The same guide sets tones for other situations. A product launch should read as excited, confident and forward-looking. An incident or outage calls for a transparent, empathetic and accountable tone. Thought leadership should be authoritative, nuanced and evidence-based. In each case the brand voice stays consistent, and the tone, meaning the emotional inflection applied to that voice, is what changes.